Dev's team edits an inventory agent's saved notes in two ways. A backend job updates them through API calls, and the agent also changes them on its own through a tool. Dev had started sketching a home-made log table, worried that only one kind of edit would leave a trace.

Memory stores in the beta Claude API on Amazon Bedrock already record both. Every change to a memory adds one memory version, which is an entry in that memory's history recording the single change and who made it. The rule holds whether the change came through the API or through a memory tool.

If the backend job makes two changes to a memory and the agent's memory tool makes three, the history gains five versions. Dev can fetch any one of them by ID:

```
GET /anthropic/v1/memory_stores/{memory_store_id}/memory_versions/{memory_version_id}
```